**New to Claude for Teachers here. When my check comes out as slides, what's in the teacher guide, and what format is it?**

On its slides path, Anthropic's k12-check-for-understanding skill tells Claude to make the teacher guide a Claude Doc, following Claude Docs' own instructions. The guide uses the sections of the skill's teacher template. For each item it repeats the wording exactly as it appears on the slide, gives the answer and interpretation table, and describes what to look for. One condition changes the format: when Claude Docs functionality isn't available, the skill has Claude write the guide as the teacher `.html` file instead.